Why might an attempt to add `acme/web` to a Claude Tag Bundle from code be blocked? One possibility is that the organization has restricted changes, a status that rules out adding GitHub repositories. Another is that the Bundle is one of those editable only in claude.ai, so the edit belongs there. Either restriction can stop an update sent to the Bundle repositories endpoints of the Claude Tag API, which is in beta for Claude Enterprise organizations.